Claude for Education account setup is the point at which users are given details about data access and control. The account is associated with a university's Claude for Education partnership, and the information shared at setup concerns how its data can be accessed and controlled. For example, the organization's designated Primary Owner manages the account and all associated data.